# Contextual Embeddings: the idea and the baseline it is measured against

Retrieval Augmented Generation (RAG) lets Claude answer from a body of documents. The documents are split into chunks, each chunk is turned into a vector called an embedding, and the chunks closest to a query are retrieved. The weak point is the split itself: a chunk embedded in isolation often lacks enough context to be matched well.

Contextual Embeddings, presented in the Claude Cookbook guide "Enhancing RAG with contextual retrieval" (published September 13, 2024), repair this before the embedding step. Claude receives two inputs, the chunk and the complete file it came from, and writes a concise explanation of what the chunk contains and where it fits in that file. This short description is said to "situate" the chunk. It is prepended to the chunk, and the combined text is embedded, which yields a richer vector representation.

The extra work is paid for once, at ingestion time, while the vector database is being built. Queries do not trigger it. HyDE (hypothetical document embeddings) works differently, adding latency to every search.

To judge whether the added context helps, the guide first measured a plain pipeline: Voyage AI `voyage-2` embeddings with cosine similarity, tested on 248 queries over 9 codebases. Its metric, Pass@k, checks whether a query's known correct chunk (the "golden chunk") appears among the first k results.

| Metric | Baseline RAG |
|---|---|
| Pass@5 | 80.92% |
| Pass@10 | 87.15% |
| Pass@20 | 90.06% |

These three figures served as the benchmark for measuring the contextual retrieval improvements.